# Worked Example: Provisioning the Sentry Triage Agent by Hand

A developer wants the Sentry triage quickstart (`managed-agents/sentry` in anthropics/claude-quickstarts), a scheduled Claude Managed Agent, but does not want to use Claude Code for setup. These commands do the job:

```bash
ant auth login
uv sync
./agents/setup.sh --org <org-slug> --project <project-slug>
uv run python deploy.py
uv run python run_now.py
```

The first line can be replaced by putting `ANTHROPIC_API_KEY` in `.env`, and leaving the flags off `setup.sh` makes it prompt for the values.

Most of the work happens in `setup.sh`. It saves the two slugs, which are not secret, in the ignored file `sentry-config.json`. Next it runs `ant apply` on three files:

- `agents/sentry-triage.md`, the agent, whose frontmatter is the configuration and whose prose is the system prompt
- `environments/sentry-triage.yaml`, the environment
- `vaults/sentry-triage.yaml`, the vault

`ant apply` creates these resources and writes their IDs to `claude-lock.json`. The quickstart repository ignores that file because each reader creates their own resources; in a project of one's own, it advises committing it.

Secrets are the one thing `ant apply` never touches, so `setup.sh` hands over to `oauth_setup.py`. That script opens the browser authorization, obtains the Sentry OAuth grant with PKCE and writes the access and refresh tokens directly to the vault. It creates the credential with `ant beta:vaults:credentials create` and probes it with `ant beta:vaults:credentials mcp-oauth-validate`. The developer never places a Sentry token in `.env`, on a command line or in the agent prompt.

`deploy.py` then reads `claude-lock.json` and schedules the agent. The last command is a manual run, which streams the session and downloads `TRIAGE_REPORT.md` to `reports/<session_id>/`.